**Q: I'm a bit lost. A server-side fallback answered on my Claude API message thread, and the user has typed their next message. What are my choices for sending it?**

There are two, and both start a new thread, because a message thread (beta, header `message-threads-2026-08-12`) keeps one model and doesn't store a fallback model's response.

1. Send the full conversation, including the fallback response and the user's next message, in a new request with `"thread": {"type": "create"}`. Keep the server-side fallback beta header on it. The SDK's thread helper takes this route for you.
2. To stay on the model that answered, read it from the `fallback_message` entry in `usage.iterations`, set `model` to it in a new thread, and leave `fallbacks` out.